**Where do I set up the MCP server that came with my plugin?**

*My Claude Code plugin bundles an MCP server with its own settings. I've been looking at `claude plugin configure`. Am I in the right place?*

For the settings of an MCP (Model Context Protocol) server bundled in a plugin, look at two other routes. From your shell, use the `--config` flag of `claude plugin install`. Inside a Claude Code session, open `/plugin` and use the **Configure** item.

The `claude plugin configure` command, available in Claude Code v2.1.285 or later, is the one for showing and saving a plugin's `userConfig` options, which are the options its manifest declares. To see which MCP servers a loaded plugin includes, run `claude plugin details <name>` and read the `Component inventory` section.